Tomás is wiring up an internal lookup tool for his company's tutoring service. His table has two columns per student: the service's own account key, such as `student_8841`, and a longer value that starts with `uprof_`. He is unsure which one belongs in the URL when he asks the Claude API for the stored record.

The longer one is correct. Get User Profile, a beta endpoint of the Claude API, has a single path parameter named `user_profile_id`. It is a string holding the ID of the user profile to get, and such IDs carry the prefix `uprof_`. A user profile is the record of an entity that a platform serves, here a student.

For the profile `uprof_011CZkZCu8hGbp5mYRQgUmz9`, the request line reads:

```
GET /v1/user_profiles/uprof_011CZkZCu8hGbp5mYRQgUmz9
```